**Testing at a published listing's own URL as its owner**

The organization that owns a published Connectors Directory listing can try Enterprise Managed Auth (Claude Team and Enterprise plans) at the listing's real URL before Anthropic marks it as supported. First the connector is added to that owning organization. Next the builder goes to https://claude.ai/directory/manage and opens the listing. On the **Auto-connect** card, beside **Test in your organization**, the control that launches the setup is **Set up auto-connect**.